Today's Claude API spend in dollars appears in no legacy report. It is read from `/analytics/cost`, after that endpoint's `data_refreshed_at` covers both the before and the after period. Tokens for the same day can be compared by a Console organization through `usage_report/messages`, using hourly buckets for each side. Any such comparison draws both periods from one API at one bucket width, puts both ends on bucket boundaries, and keeps `ending_at` no later than a `data_refreshed_at` value observed earlier.